**Local sessions in Claude Desktop: which managed settings apply**

A local session in Claude Desktop is a Claude Code session that runs on the user's own machine. A managed settings file deployed to that machine's disk applies to it. Managed settings that an administrator pushes remotely through the admin console reach it too, provided the session is on Anthropic's API and authenticates with an eligible login. In that case, Claude Code by default ignores most of the file on disk.